**Tracing what one chat removal takes with it**

Picture a claude.ai chat in the unified Claude experience with several messages, an attached PDF, and a cloud session started for it, which in turn started a second session. One Compliance API call from a Claude Enterprise organization irreversibly removes the chat, the messages, the PDF, and the first session, and the chat drops out of list responses. The second session remains, because it was started by a session and not for the chat. The call is Delete chat.